Arjun, a product manager, uses Claude Code in the Desktop app. A colleague told him that a box pops up asking whether to let through a note from another session, but Arjun has never seen one and thinks his install is broken.

The colleague works in a terminal. When Claude Code's default rules hold a cross-session message, meaning text sent by Claude in another of your sessions, an interactive terminal session opens an approval dialog. The Desktop app can't show that dialog. A held message there waits until the `dialogExpiry` deadline, five minutes by default, as in non-interactive sessions.

If Arjun wants each message delivered to Claude without an approval step, the setting to use is `crossSessionInbound` with the value `accept`. The default rules decide only when no value of that setting applies.